# Worked example: rolling out a fixed MCP server set for Claude Code on macOS

Priya administers a fleet of Macs and wants each developer's Claude Code to use an approved group of MCP servers. She deploys `managed-mcp.json`, which takes exclusive control of MCP, to `/Library/Application Support/ClaudeCode/managed-mcp.json`.

**Credentials.** Since any user of a machine can read the file, she keeps keys out of its `env` blocks. One internal server takes its token from each developer's environment through `${VAR}` expansion. Her alternatives were OAuth or per-user headers, or a `headersHelper` that produces credentials at connection time.

**Upgrade planning.** Part of the fleet runs v2.1.304 or earlier, and her `allowedMcpServers` list blocks one of the file's servers. Allowlist blocking of this kind lapses without notice: from v2.1.259 for servers with no `${VAR}` expansion, and from v2.1.305 for servers that expand variables only in `env`. She adds the server to `deniedMcpServers` in managed settings before anyone upgrades. A separate `managed-mcp.json` per user group would also have worked.

**First check.** On a test Mac she runs `claude mcp list`, expecting only the file's servers and any provided through `managedMcpServers`. A developer's personal server appears, which tells her Claude Code isn't reading the file. She reviews the path and the parent directories' permissions and corrects the problem.

On the next run the file's servers are missing, and `MCP config diagnostics` lists errors for the enterprise config. She fixes them, the developer restarts Claude Code, and the list is right.

**Second check.**

```bash
claude mcp add --transport http test https://example.com/mcp
```

It fails with `Cannot add MCP server: enterprise MCP configuration is active and has exclusive control over MCP servers`, confirming the policy. The placeholder URL is fine, because the rejection comes before any connection.